Lyft's support experience before Claude felt robotic, according to Anthropic's case study on the company. Customers moved through rigid workflows and received copy-pasted responses that did not address their actual situations. On the agents' side, Lyft was beginning to see signs of burnout. Agents were trying to respond and close chats quickly, which left them without time to actually understand the issue a customer had raised.